`filesystem.disabled` with credential masks still in force is one way a Linux wrap in Anthropic Sandbox Runtime (srt) carries no write restrictions at all. The other is a library caller passing no write config while a `denyRead` entry or a mask still seeds a pin, a mountpoint on an ancestor of a protected path. Either way the whole tree is bound writable. The wrap then gets the same pins, the same top-level covers and the same `EXDEV` boundary between top-level directories as `allowWrite: ["/"]`.